**Pair groups in Claude apps gateway: letting a developer choose which team to bill**

A pair group is an identity provider (IdP) group created for two teams together, backed by its own entry under `managed.policies` in `gateway.yaml`. It applies to Claude apps gateway deployments on AWS that split Amazon Bedrock spend by team, where each team has a tagged application inference profile and its own model id. With a pair group and its policy in place, a developer who works for both teams can decide, session by session, which team's profile pays for their Claude Code usage.